**The admin page and the Compliance API both show CA additions for our Claude Enterprise MCP tunnel. Can I treat them as two independent sources that back each other up?**

Not fully independent, because they share a delivery path. A newly added certificate authority (CA) does appear in two places: on the tunnel's page in **Organization settings > Tunnels** (https://claude.ai/admin-settings/tunnels), and in the Compliance API if that's turned on. Both records reach you through Anthropic's content delivery network (CDN).

That matters for your threat model, since a compromised CDN can steal both tunnel tokens in transit or an Owner's claude.ai session and add its own CA. If the Compliance API is off for your organization, the tunnel's page is the record you have, as Anthropic sends no email about CA changes.